While drafting a test for her brewery's inventory tools, Lena thinks of a question that a head brewer would really ask a language model. She is unsure the current tools can reach the answer, and she is tempted to delete it.

The MCP Server Evaluation Guide, in Anthropic's mcp-builder skill, advises against narrowing the test that way: "DO NOT let the MCP server RESTRICT the kinds of questions you create." An MCP server is what provides the tools an LLM uses. The guide asks for challenging and complex questions and accepts that some may not be solvable with the available tools. Questions may require specific output formats, such as datetime vs. epoch time or JSON vs. Markdown, and may need dozens of tool calls to complete. Lena keeps the brewer's question in her set even though the tools might fall short.